A security vendor builds a tool that triages vulnerability reports. One engineer saw a model named Mythos in the Claude lineup and assumes it is a stronger option the team is missing.

Claude Mythos 5.2 (`claude-mythos-5-2`) is the same model as Claude Fable 5.2. Capabilities, limits, per-token pricing and API behavior all match. That includes the history-editing check, which applies when earlier conversation turns are changed and is enforced for every account on both.

What differs is access. Claude Mythos 5.2 is available only to organizations verified through Anthropic's verification programs, such as the Cyber Verification Program. The engineer should find out whether the vendor's organization has that verification. If it does, the tool can use `claude-mythos-5-2`. If it does not, the right ID on the Claude API is `claude-fable-5-2`.